`async_client.messages.stream()` is the asynchronous form of the streaming helper in the Claude API Python SDK, where `async_client` is an async client. It mirrors the synchronous pattern: the call takes the same arguments, the stream is opened with `async with`, and the text chunks in `text_stream` are read with `async for`.

```python
async with async_client.messages.stream(
    model="claude-opus-5-6",
    max_tokens=64000,
    messages=[{"role": "user", "content": "Write a story"}]
) as stream:
    async for text in stream.text_stream:
        print(text, end="", flush=True)
```